The Agility CMS MCP server, which gives AI assistants access to a user's Agility instances, authenticates with OAuth 2.0 against the user's existing Agility account. It inherits the permissions that the account already has. As the Claude marketplace listing puts it, "Read-only users stay read-only." The listing adds that the server can't escalate access beyond what the account already grants.